Being stateful by design has a compliance consequence for Anthropic's hosted agents. Sessions keep conversation history and the state of their sandbox, and for this reason neither Zero Data Retention (ZDR) nor HIPAA eligibility is available for Claude Managed Agents. The cma-primitives.md inventory in the anthropics/launch-your-agent repository, refreshed against the live docs on 2026-09-21, lists this among the product's notable constraints.